The finance dashboard at a recipe app company needs a monthly view of both Claude consumption and dollars spent. Its developer wrote a script against the older reporting interface for both numbers and now wants to point it at a new Google Cloud setup.

That setup is Claude Models on Google Cloud (Anthropic managed), the Claude API that Anthropic runs and that a Google Cloud project reaches. Two reporting APIs are available there, with different coverage. The Usage and Cost Analytics API is supported and is in beta. The legacy Usage and Cost API is supported for its usage endpoint only.

The half of his script that pulls usage from the legacy API therefore has a supported endpoint, while the half that pulls cost from it does not. For the spending side of the dashboard, he should build on the Usage and Cost Analytics API and note its beta status.